# How to prepare the network for Claude Desktop in Claude for Government

Work through these steps before rolling out the Claude Desktop application on Claude for Government.

**1. Allow the service hostname.** Your agency receives a Claude for Government service hostname during onboarding. The desktop application uses it to fetch configuration and to run model inference.

**2. Allow the three sign-in destinations in the browser.** Sign-in takes place in each user's default browser. That browser has to reach the service hostname from step 1, your agency's identity provider, and the Claude for Government sign-in service. The sign-in service is a separate host, and your Anthropic representative supplies its name.

**3. Don't look for an IP list.** No IP addresses are published for the service host or the sign-in host. The Claude API documentation has an IP addresses page, but it describes the Claude API and does not cover the Claude for Government hosts.

**4. Decide about non-essential services.** The app also contacts a set of non-essential service hosts. Blocking that traffic leaves the app running, but without icons, previews, and widgets. Anthropic-bound telemetry endpoints need no rule, because Claude for Government does not contact them.

**5. Test your proxy.** The desktop application uses the proxy settings of the operating system, PAC URLs included. Some traffic bypasses the proxy. One case involves the Cowork sandbox, the virtual machine where Cowork runs shell commands: where no proxy settings reach it, as on Linux, its commands connect directly. TLS inspection at the proxy should work, but confirm that in your own environment before rollout.